Showing a user where a claim came from in a PDF takes three pieces of information: the quoted words, the document's name and the pages. The Claude API's citations feature, supported by `claude-sonnet-5-5` and all other current Claude models, delivers them as `cited_text`, `document_title`, and the pair `start_page_number` and `end_page_number`. The title repeats whatever your request set on the document block. The citation format depends on the document type, and for PDFs its `type` is `"page_location"`, which Python SDK code can test on a `citation` object.

```python
if citation.type == "page_location":
    print(citation.cited_text, citation.document_title)
    print(citation.start_page_number, citation.end_page_number)
```